**Is there an API that lists our SSO connections? We have several organizations under one parent, and I'd rather not click through each.**

The Compliance API has it. `GET /v1/compliance/organizations/{organization_id}/settings` includes an `identity_providers` setting with the parent organization's identity provider (IdP) connections, ordered from oldest to newest. Each connection has `id`, `directory_sync_enabled`, `sso_enabled`, `shown_at_sign_in` and `sso_restricted_to_scim_directory_members`.

One call is enough, because all organizations under the same parent report the same list. You need an API key that is not restricted to a single organization, since other keys don't get this setting.

```bash
curl https://api.anthropic.com/v1/compliance/organizations/$ORGANIZATION_ID/settings \
    -H 'anthropic-version: 2026-10-21' \
    -H "Authorization: Bearer $ANTHROPIC_COMPLIANCE_API_KEY"
```